Asana's V1 beta MCP server, at `https://mcp.asana.com/sse`, is deprecated. The README of the Asana plugin for Claude Code, in the anthropics/claude-plugins-official repository, says that this server shuts down on Wednesday 5 August 2026. The plugin does not use the V1 address. It connects Claude Code to Asana's V2 MCP server instead, which is reached at `https://mcp.asana.com/v2/mcp`.